A protein engineer has just pasted a long request for binder candidates into Claude Code and has a group meeting in ten minutes. She wonders whether she must stay at the terminal. The Binder Gauntlet guide, for the binder-gauntlet skill in Anthropic's anthropics/life-sciences repository, says she does not need to watch.

On Route A, where Claude Code runs on a GPU machine she controls, the guide describes what follows the design brief. Claude reads `TOOLS.md`, the file stating where the GPU work runs and how each tool is called, and reads the target structures. It reports the chosen binding site within a few minutes. It then puts the controls through the screen and starts the first generator batches. If Claude asks a question, she should answer it; otherwise she lets it work.